Tom has just become operations manager at an animal welfare charity with seven programs and two fundraising campaigns. His to-do list says "charts for everything," and he cannot decide where to begin.

With Claude, the better route is to build visualization capacity incrementally. Rather than attempting it all at once, he should start with a single dashboard that covers the charity's most important program or campaign. Organizations that try to visualize everything simultaneously often give up when the work overwhelms them.

Tom picks the adoption program. He enables code execution and file creation in settings, which is essential for working Excel dashboards with formulas, charts and conditional formatting. Then he uploads that program's data as an XLSX or CSV file and asks Claude for one dashboard. The other six programs and both campaigns wait until updating this one feels effortless.